Amara's language-learning app should prepare a study plan the moment someone signs up. No timetable fits, since signups come at any hour, and she wonders what tells the agent to start.

The interview guide in Anthropic's launch-your-agent skill classes this as event-driven, along with "when a PR opens" and "when an email arrives". The trigger comes from the founder's side. Her app calls the Claude Managed Agents API from its own webhook handler, the code that receives the signup event. That call either creates a session or calls `deployments/run`.

Claude Managed Agents has webhooks too, and they are easy to confuse with the trigger. They work in the other direction, notifying Amara's app about session lifecycle. Her handler starts the run, and the Claude Managed Agents webhooks report back on how the session progresses.